# Rollout plan: four stages from Claude Opus 4.5 to Claude Opus 5.6

This plan covers the recommended tuning work for a market research agent on the Messages API, staged so that each change can be checked separately.

**Stage 1: request cleanup.** Strip `interleaved-thinking-2025-05-14` and `effort-2025-11-24` from every call. Drop `fine-grained-tool-streaming-2025-05-14` as well, and instead set `eager_input_streaming: true` on each user-defined tool that needs fine-grained streaming. Calls left with no beta feature move to the SDK's standard Messages method. Other services differ: one on Claude Opus 4.1 removes the interleaved thinking header plus `token-efficient-tools-2025-02-19` and `output-128k-2025-02-19`, and one on Opus 4.7 or 4.6 removes any header it sends for the 1M token context window, which Claude Opus 5.6 serves without one.

**Stage 2: tool loop.** Test a response in which the model calls a server tool and a client tool together, something Claude Opus 5.6 does more frequently than Claude Opus 5.5. The agent's reply must consist solely of `tool_result` blocks. Adding any other block makes the request fail with a 400 error.

**Stage 3: prompts.** The instructions were tuned for Claude Opus 4.5, so compare them with the prompting guidance for Claude Opus 5.5 and then for Claude Opus 5.6. Measured against Opus 5.5, the new model is more concise, can read more during research, and can start using tools before it lays out a plan.

**Stage 4: effort.** Do not assume the old level transfers, since an identical level yields a different amount of thinking on a different model. Start from `medium`, try several levels on saved research tasks, and choose by quality, cost, and latency.